**Q: Is there a way to check air freight prices or follow a shipment without leaving Claude?**

Yes. CargoAi, which is listed in the Claude marketplace at claude.com/marketplace/plugins/cargoai, is meant for that job. Its tagline reads "Instant air cargo rates, quotes & tracking", and its listing says that it lets you browse rates and track air cargo directly from Claude. Those two activities cover both halves of your question: looking at what air cargo costs and following cargo as it moves. The marketplace page for CargoAi has an "Add to Claude" button, which opens in a new tab.